# Timeline of a Zoom Video SDK session on Windows

The Video SDK Windows preflight runbook in the partner-built Zoom plugin (anthropics/knowledge-work-plugins) sets expectations for each phase of a session.

**At startup.** The app initializes the SDK client or context and registers its event listeners.

**Before joining.** It generates or fetches the session token from the backend.

**At the join.** The app joins the session and establishes media streams.

**During the session.** Participant, media and control events are handled as long as the session is active. Three rules apply to event and state handling. Participant state stays keyed by user/session IDs. Subscribe and unsubscribe transitions are reconciled for video, audio and share streams. Reconnect events and device-change events are treated as first-class state transitions.

**At the end.** The app leaves or ends the session and releases helper and client resources. Listeners are removed as well, to avoid duplicate callbacks on rejoin.

**Before a deployment update.** SDK version compatibility is checked again.

## Probes for these phases

The runbook's three quick probes, which are short tests of the running app, line up with this timeline. Token issuance and the join flow should succeed once end-to-end. Audio/video publish-subscribe operations should complete with the expected callbacks. Leaving and rejoining should work without leaked listener or stream state.